**Exercises with answers: steering a Managed Agents session from TypeScript**

The exercises use this Claude Managed Agents snippet, in which `openStream` and `sendMessage` are the application's own helpers for opening the SSE event stream and sending a user message:

```ts
const stream = await openStream(sessionId);
await sendMessage(sessionId, "Summarize the README");
await sendMessage(sessionId, "Actually also check the CONTRIBUTING guide");
await sendMessage(sessionId, "And compare the two");
```

**1. The code never waits for a reply between messages. Is that a bug?**
No. User events are queued on the server and processed in order. Reading `stream` shows the agent working through the three messages in sequence and responding to them as one coherent turn.

**2. A chat bridge forwards each message the moment the user sends it. When does that fail?**
It fails while the session has `stop_reason: requires_action` (a call is waiting on the client) or `budget_reached` (paused at its budget). Only settle events, such as tool results, tool confirmations and interrupts, are accepted in those states, and a `user.message` gets a 400. With async tools, a session waiting on the client usually accepts the message.

**3. The user writes "stop, review the changelog instead", and the bridge sends only `user.interrupt`. What does the agent learn?**
Nothing about the changelog. The interrupt never reaches the agent as a message; the agent just halts mid-task. The new instruction needs its own follow-up `user` event.

**4. An outcome (a rubric-graded iterate loop started with `user.define_outcome`) was active during that interrupt. What is recorded?**
`span.outcome_evaluation_end.result` becomes `"interrupted"`. Had the session been paused at its budget, that mark would not be made, because an interrupt at a budget pause is accepted and then ignored.